`OnAttendeeRoleReceived(IBOAttendee* attendee)` is the participant-side handler in the Zoom plugin's breakout room workflow for the Zoom Windows Meeting SDK. `IBOAttendee` is the interface of the Attendee role, which can join an assigned breakout room. Once that role is received, the handler calls `JoinMyBreakoutRoom(attendee)` so that the participant joins their assigned room.

```cpp
void OnAttendeeRoleReceived(IBOAttendee* attendee) {
    // As a participant, join your assigned room
    JoinMyBreakoutRoom(attendee);
}
```